`name` and `model` are the only required fields when you define an agent in Claude Managed Agents (beta). `name` is a human-readable name, and `model` is the Claude model that powers the agent. Seven more fields can be added: `system`, `tools`, `mcp_servers`, `skills`, `multiagent`, `description` and `metadata`. Of those, `description` says what the agent does, and `metadata` holds arbitrary key-value pairs for your own tracking.